Two things puzzled Arjun after an update. Pressing the left arrow no longer got him out of the screen showing his code changes, and a familiar startup message about a broken command had vanished, although he had never repaired anything.

Both were deliberate changes in Claude Code 2.1.203 (July 7, 2026). That release changed the left arrow so that it no longer closes the background tasks, diff and workflow detail views. The key that closes them is Esc, so Arjun presses Esc to leave the diff view.

The release also removed the "claude command missing or broken" warnings from startup. A quiet launch therefore doesn't show that the problem is gone, because the warnings moved to `/doctor` and `/status`. Arjun runs either command inside a Claude Code session to see whether the warning still applies to him.